**We have a mix of cloud and self-hosted environments. Will the archive call hand back a different kind of object for each, so I need two response types in my code?**

One type covers both. The Claude API's beta Archive Environment endpoint, `POST /v1/environments/{environment_id}/archive`, returns a `BetaEnvironment` object, which is the unified Environment resource for cloud environments and self-hosted environments alike. So whichever kind you archive, the response is a `BetaEnvironment`. In the documented 200 response the object's top-level `type` is `"environment"`, and the fact that the sample environment is a cloud one shows up deeper, inside its `config`, where `type` is `"cloud"`.